**Building a marketplace archive that will be accepted**

When a build step zips a plugin marketplace directory for checking in Claude Enterprise, keep the file within 32 MB and compress it with DEFLATE or STORE only. Files may go straight at the top level or under a single enclosing folder, so an archive downloaded from a Git host already has a suitable layout. Treat any commit reported for that archive with care: it comes from the ZIP comment the host may have recorded, nobody verifies it, and it surfaces as `commit_sha` in the response of the Plugins API's `validate_archive`.